**I assumed only admins could bring plugins into our Claude Team workspace. Can regular members add them too?**

They can, if the organization allows it. In a Claude Team or Enterprise organization, a member opens their plugins page at claude.ai/customize/plugins/yours and selects **Add**. The menu offers four ways to add a plugin of their own: a marketplace by URL (a marketplace being a source of plugins), an uploaded file, **Create a plugin**, or **Create with Claude**.

These options are governed by the same organization setting that lets members create skills. You'll find it under **Policy** in **Organization settings**, labeled **User-created skills**, or **Members can create plugins** when **Policy** is a page of its own. On Enterprise, a member with custom roles additionally needs the **Create skills** capability.